`event_deltas[]`, the query parameter that enables live previews on a Claude Managed Agents event stream, needs care on a shell command line. Bare `[]` is a glob pattern, so the brackets must be protected. Either wrap the URL in quotes or percent-encode the brackets as `%5B%5D`. The encoded form of the path and query looks like this:

```
/v1/sessions/{id}/events/stream?event_deltas%5B%5D=agent.message
```